**Trying a prompt on Claude without writing a program**

A quick prompt test against Claude Opus 5.6 needs no project and no SDK code, because a single shell command can carry the model ID, the token limit and the user message. The tool for this is Anthropic's CLI, invoked as `ant`. Install it with `curl -fsSL https://platform.claude.com/install/ant.sh | sh`, then use its `messages create` subcommand:

```bash
ant messages create --model claude-opus-5-6 --max-tokens 1024 \
  --message '{role: user, content: "Suggest a name for a bakery."}'
```